Setting `max_tokens` felt like enough protection to the author of a database-migration agent on the Claude API. Then one job looped through schema checks all afternoon without any request reaching that cap.

`max_tokens` is one of three hard stops for a Claude task, meaning limits enforced from outside the model that the model cannot see. The API enforces it, and it applies to a single response. A loop of many short responses can therefore stay under it on every request.

The other two stops are the application's job. A cap on calls per task is enforced by the developer's own code, which counts the calls and ends the loop at the cap. A task timeout is also enforced by that code, which ends the task when its seconds run out. Since looping is this agent's risk, the call cap is the stop to write, paired with a last-call message.